**Give me the mental model: what actually happens to our Claude Platform data and features once we supply the encryption key?**

Sort everything into three groups. With customer-managed encryption keys (CMEK), the first group is data encrypted with your key, such as message content, files, and MCP and tool configuration. The second is features that are turned off or behave differently; the Playground in the Claude Console, for instance, loses History and Share in a workspace that uses your key. The third is data that stays encrypted with Anthropic's key, including audit logs, cache, and anything written before your key took effect.

This breakdown applies to Claude Platform. Claude Enterprise has a separate description of CMEK coverage, so check that one if your organization uses that product.